rill-development and rill-model are two of the eight skills in the Rill plugin, a Claude marketplace plugin for the Rill business intelligence platform. The rill-development skill deals with project structure and development patterns. The rill-model skill deals with data models, one of Rill's resource types, and its coverage includes incremental and partitioned loading.